A test fails in a database-design helper. Its fixture is a chat about a recipe app: the user asks for entity names, Claude proposes Recipe, Ingredient, Step and RecipeIngredient, and the user says, "Good. Now suggest field names for Recipe." The test sends that history to be condensed and asserts that field names come back.

The assertion is wrong. A request for on-demand compaction (Claude API, beta header `compact-2026-09-04`, `"compaction": {"type": "summarize"}`) is separate from the conversation's turns and generates no answer. In Anthropic's example of this same chat on `claude-opus-5-6`, the response is a lone `compaction` block whose summary ends, "The user then asked for field names for Recipe." The question is recorded and left unanswered. The test should instead check that `stop_reason` is `"compaction"` and that `content` holds one block of that type.